An operations engineer at a logistics firm runs a nightly job that rejects stale requests for more spending room. Network hiccups sometimes make the job resend a call, and he had started keeping a local list of IDs so that he never rejected the same request twice. With the Claude API's Deny Spend Limit Increase Request endpoint (`POST /v1/organizations/spend_limit_increase_requests/{spend_limit_increase_request_id}/deny`), that list is unnecessary for repeats. The endpoint is idempotent on requests whose status is already `denied`, meaning a second denial of the same request is safe to send. One case still needs handling: if a colleague approved the request in the meantime, so its status is `approved`, the deny call returns HTTP 400. His job should treat that response as a possible sign that someone else decided first.